**Task budget spend compared with tokens sent**

A task budget, the advisory token allowance set by `task_budget` in `output_config`, tracks a different total from the input a client transmits. In an illustrative three-request turn with `total: 100000`, payloads of about 20, 7,800 and 13,000 input tokens add up to about 20,820, while 19,000 tokens count against the budget. The original user message is sent three times and the first assistant message twice, yet each is counted once. The feature is a Claude API beta (header `task-budgets-2026-03-13`) on supported models such as `claude-opus-5-6`.